**Q: Can someone just paste a working curl command for permanently deleting a Claude project document with the Compliance API?**

Here is the pattern for the Compliance API's Delete project document endpoint:

```bash
curl https://api.anthropic.com/v1/compliance/apps/projects/documents/$DOCUMENT_ID \
    -X DELETE \
    -H 'anthropic-version: 2026-10-21' \
    -H "Authorization: Bearer $ANTHROPIC_COMPLIANCE_API_KEY"
```

Set `DOCUMENT_ID` to the document's tagged ID, for example `claude_proj_doc_abc123`, and set `ANTHROPIC_COMPLIANCE_API_KEY` to your compliance API key. The `-X DELETE` flag supplies the HTTP method. Running the command hard-deletes the project document, so the removal is permanent once it succeeds.